How does a toolset in a Claude Messages API request say which Model Context Protocol (MCP) server it configures? It repeats that server's identifier. In `{"type": "mcp_toolset", "mcp_server_name": "example-mcp"}`, the value `example-mcp` points back to the `mcp_servers` entry that was given the same string. The identifier is mandatory, unique to its server, and referenced by exactly one toolset in `tools`. In the beta MCP connector it is stored in the server definition's `name` field, written `"name": "example-mcp"`.